**I thought the search-terms-in-URL issue was only about old phone apps. If I type a project name into a lookup box on the web, that's fine under CMEK?**

It isn't limited to old apps. On Claude Enterprise with a customer-managed encryption key (CMEK), search boxes that find items by name, such as projects, artifacts, or members, put the typed terms in the request URL on the web as well as in the apps. From there the terms might be recorded in logs outside your key. The search panel in the side menu of the Claude mobile apps is one of these boxes. The version cutoffs you have in mind concern chat search in Claude for iOS and Claude for Android.